**Lenient validation of skill names**

Lenient validation is the practice, for an agent or tool that implements Agent Skills, of warning about problems while still loading the skill when possible. Two `name` problems get this treatment: a name that doesn't match the parent directory name, and a name longer than 64 characters. In both cases the client warns and loads the skill anyway. The Agent Skills specification itself sets strict constraints on `name` (matching the parent directory, character set, maximum length), and lenient validation relaxes them deliberately for compatibility with skills authored for other clients.